Lowering or raising Claude's effort level for later turns, while the cached prompt prefix keeps matching, is done by appending a `system` message that holds the new `output_config.effort`. Whether that works depends on both the model and the platform, because support is limited to select models and the lists are not identical. Claude Haiku 5.5, for example, is covered on the Claude API but not on Amazon Bedrock (`bedrock-runtime`). This Messages API capability is called per-message effort, and its status is beta wherever it is offered.